**Key metrics in the Zoom plugin's Form Completion Assistant**

The Form Completion Assistant use case, in the partner-built Zoom plugin of Anthropic's knowledge-work-plugins repository, names four key metrics for form help delivered through the Zoom Cobrowse SDK: form abandonment rate, time to complete, error rate, and customer satisfaction. The first three are compared without and with assistance: 35% versus 8% abandonment, 15 versus 8 minutes on average, and 3.2 versus 0.8 errors per form. Satisfaction is expressed as a CSAT score (4.7/5) and an NPS (+68). These figures are illustrative, and the use case cites no data behind them.